To read a Zoom account's settings, send `GET /accounts/{accountId}/settings`; to change them, send `PATCH` to that path. Locked settings sit on a separate path, `/accounts/{accountId}/lock_settings`, which likewise accepts `GET` for reading and `PATCH` for updating. In the Zoom Accounts API inventory kept by the Zoom plugin for Claude, the operation IDs are `accountSettings` and `accountSettingsUpdate` for regular settings, and `getAccountLockSettings` and `UpdateLockedSettings` for locked ones.